**Q: Once my tool runs on another thread, who posts the result? Do I need a queue back to the main loop?**

Let the thread post it. For async tools in Claude Managed Agents (beta, header `managed-agents-2026-04-01`), the Python event loop only starts the work:

```python
case "agent.custom_tool_use" if event.name == "deploy":
    threading.Thread(target=deploy, args=(event.id, event.input)).start()
```

The target function does both jobs:

```python
def deploy(call_id: str, tool_input: dict[str, object]) -> None:
    try:
        text, is_error = run_deploy(tool_input), False  # Your own code
    except Exception as error:
        text, is_error = f"Deploy failed: {error}", True
    client.beta.sessions.events.send(
        session_id,
        events=[
            {
                "type": "user.custom_tool_result",
                "custom_tool_use_id": call_id,
                "content": [{"type": "text", "text": text}],
                "is_error": is_error,
            },
        ],
    )
```

Meanwhile the main loop goes on reading events and is free to send further messages to the agent. This handler skips the call's permission outcome, so restrict it to tools on `always_allow`, the default for custom tools created through the API.